Code that always attaches a cache breakpoint to the final entry in `messages` will fail with a 400 once that entry is a one-turn reminder. Under the Claude API beta `mid-conversation-system-clear-at-2026-08-21`, such a reminder is a system-role message that renders for a single turn, and it is not cache-eligible. The fix is to move `cache_control` back to the preceding user turn whenever the last message is a `role: "system"` entry with `clear_at: "next_user_message"`.